**`ant auth logout --profile flagged-messages`**

`ant auth logout --profile flagged-messages` ends the CLI sign-in used on Claude Platform to read a Safety Case's flagged messages through the beta Safety Cases API. Run it when you finish reading, and then switch back to the CLI profile that you used before:

```bash
ant auth logout --profile flagged-messages
```

With no other profile on the computer, use a different command in its place:

```bash
ant auth logout --all
```